A batch job that drafts property listings overnight saves whatever text comes back. In the morning, agents find a few truncated descriptions and one record that is no listing at all.

The Rust job should look at why Claude stopped before saving. In the Claude API's Rust SDK (the `anthropic` crate, in beta), `message.stop_reason` is an `Option<StopReason>`. `Some(StopReason::Refusal)` signals that the model refused, and `message.stop_details` holds the details. `Some(StopReason::MaxTokens)` signals a reply that was cut off, which calls for a higher `max_tokens`.

```rust
use anthropic::types::messages::StopReason;

match message.stop_reason {
    Some(StopReason::Refusal) => eprintln!("skipped: {:?}", message.stop_details),
    Some(StopReason::MaxTokens) => eprintln!("truncated: raise max_tokens"),
    _ => println!("{}", message.text()),
}
```

Only the last arm uses `message.text()`. If the job continues a conversation, it leaves out any reply that is empty, refused or cut off in a tool call.